# Self-test: message thread calls and fallbacks across SDKs

These exercises cover message threads, a beta feature of the Claude Messages API that keeps a conversation server-side briefly so that each later request sends only new messages.

**1. Write the two Go calls that create a thread helper and send a turn.**

```go
client.Beta.Messages.NewThread(anthropic.BetaMessageThreadCreateParams{...})
thread.Send(ctx, anthropic.BetaMessageThreadSendParams{...})
```

The constructor is `NewThread`, and the helper needs `github.com/anthropics/anthropic-sdk-go/v2` v2.2.0 or later.

**2. Do the same in Java.**

```java
client.beta().messages().thread(ThreadCreateParams.builder()...build())
thread.send("...")
```

Java builds its parameters with `ThreadCreateParams.builder()`, and the turn shown is a plain string. The helper ships in Java 3.2.0 and later.

**3. A helper receives `thread_not_found`, replays the full conversation in a new create request, and then gets `thread_not_found` on the very next continue request. What does that pattern indicate, and what follows?**

It marks a conversation the API can't store. The outcome depends on how the helper was created. With `continue_unthreaded`, it stops using `thread` for that turn and all remaining turns. Without the setting, it performs a full replay on each turn.

**4. A TypeScript developer on a release that includes the thread helper wants the beta tool runner to run without a thread. What do they pass, and when?**

They pass the option at creation: `toolRunner({ ..., thread: false })`. The Python form is `tool_runner(..., thread=False)`. The option is needed because, in those releases, the runner uses a thread by default on platforms that support threads.